**I find the Console's session viewer easier to read than a text interface. Can `ant` give me that for a session I'm debugging?**

Add `--web` to the `ant` CLI's connect command, and you get the browser viewer in place of the terminal view:

```sh
ant beta:sessions connect sesn_011CZkZAtmR3yMPDzynEDxu7 --web
```

The CLI serves the Console's session viewer itself, from a local server bound to `127.0.0.1`. The page sends its requests only to that local `ant` process, and the process makes the Claude API calls, so your credentials stay in the CLI and never reach the browser. Coverage differs as well: for a multiagent Managed Agents session (beta), the browser viewer follows every thread, whereas the terminal view follows only the primary one.